The `tool_changes` field on a `compaction` block records the net tool changes made in the messages that Claude API on-demand compaction (beta `compact-2026-09-04`) summarized. It appears when the compaction request also carried the `inline-tools-2026-09-15` beta header. Send the block back unmodified, include that header on every request containing the block, and the tool changes carry over by themselves with nothing to re-declare. A block that lacks `tool_changes` carries no tool changes, so the application has to declare them again in a `role: "system"` message.